Simply powering off the server was a theater company's first reaction when a secret for its early Claude link to the costume catalog got out. The stage manager, who is also the organization's admin, wonders what else has to be shut.

The page for this research preview MCP tunnel in claude.ai says "This is a beta tunnel." After any leak, cutting off such a tunnel's access starts with three Owner steps, in order:

1. On the **Tunnels** page, revoke each active Tunnels API key with **Manage keys** under **Tunnels API**.
2. In **Organization settings > Connectors** (claude.ai/admin-settings/connectors), remove each custom connector that points at the tunnel domain.
3. Archive the tunnel.

Archiving is permanent, so this tunnel won't come back. The company then contacts its Anthropic account team, and setting up a new tunnel requires access to MCP tunnels.